# Review: a plan to have Claude Tag triage alerts in a channel

A teammate proposed this plan for a Slack channel on the default **Respond automatically** option of **How Claude participates**:

```
1. The monitoring bot posts each alert as plain text, with no mention.
2. Claude Tag sees the alert and investigates it.
3. Claude Tag also investigates any bug a person reports, tagged or not.
```

**Steps 1 and 2 will not work.** Claude Tag does not reply to an untagged message posted by another app or bot. It reads the message as context only. Have the bot include `@Claude` in its message, and do not treat that as a certainty, because there are cases where an app's mention goes unanswered.

**Step 3 assumes too much.** For each channel message under this option, Claude does nothing, offers to help, replies briefly in a thread, starts a working session in the thread, or hands the message to work already in progress. Nothing is the usual outcome, particularly while no one has said which kinds of messages to answer. An investigation calls for a working session, the mode Claude uses for requests needing investigation, tools, or a longer exchange. Claude opens one for an untagged message only after someone in the channel has told it to take on that kind of work.

**Suggested change.** State the kind of work in the channel and ask Claude to remember it, following the shape of this example:

```
@Claude remember for this channel: answer questions about the deploy process without waiting to be tagged
```

Swap in bug reports as the subject. The instruction goes into channel memory and then governs messages from everyone in that channel.